# How to list the workspaces of a service account with curl

These steps call List Workspaces For Service Account, a beta organization endpoint of the Claude API that returns the workspaces a service account belongs to.

**1. Get the right credential.** The call needs an OAuth access token with the `org:admin` scope. Obtain it by running the command below or through a workload identity federation rule. An Admin API key will not work, because this endpoint does not accept one.

```bash
ant auth login --scope org:admin
```

**2. Identify the account.** The only path parameter is `service_account_id`, a string that holds the ID of the service account.

**3. Send the request.**

```bash
curl https://api.anthropic.com/v1/organizations/service_accounts/$SERVICE_ACCOUNT_ID/workspaces \
    -H 'anthropic-version: 2026-10-21' \
    -H "Authorization: Bearer $ANTHROPIC_API_KEY"
```

Despite its name, the variable `$ANTHROPIC_API_KEY` must contain the `org:admin` OAuth access token from step 1. The `anthropic-version` header is optional, and so is the `anthropic-beta` header, which the endpoint also accepts.

**4. Choose a page size if needed.** The optional `limit` query parameter sets how many results a page holds. It defaults to 20 and takes values from 1 to 100.

**5. Fetch the remaining pages.** Read `next_page` from the response and send it back as the `page` query parameter. The cursor is opaque, so pass it along exactly as received.

```bash
curl -G https://api.anthropic.com/v1/organizations/service_accounts/$SERVICE_ACCOUNT_ID/workspaces \
    --data-urlencode "limit=100" \
    --data-urlencode "page=$NEXT_PAGE" \
    -H 'anthropic-version: 2026-10-21' \
    -H "Authorization: Bearer $ANTHROPIC_API_KEY"
```

Stop when `next_page` comes back as null, which means that no more results remain.